**A message that references a file is rejected after a successful upload**

An upload to a self-hosted Claude Managed Agents server can succeed while the next request, the one that uses the file, comes back with `400`. One cause is that only the upload carried the files beta. The preview Files API on a self-hosted server checks for it on uploads, lists, reads, downloads and uses alike. Add `self-hosted-files-2026-12-09` to each of those requests, and keep it away from calls to the hosted service, which won't accept it.